**Claude-User**

Claude-User is the agent that Claude may use to access websites when individuals ask it questions. It lets site owners control which sites can be reached through these user-initiated requests. If a site disables Claude-User, Anthropic's system is prevented from retrieving that site's content in response to a user query. The trade-off is that the site's visibility for user-directed web search may be reduced.